Once the user has picked policy sections, the policy-starter skill in the ai-governance-legal plugin of Anthropic's claude-for-legal repository has Claude request two further inputs before drafting. One is the audience: all staff, legal team only, attorneys plus staff, or a client-facing version also needed. That answer drives the tone and the glossary. The other is the deployment context: law firm, in-house legal at a company, legal aid or clinic, or government. It determines which model policies Claude searches for.